**Admin API key rotation for a leaver: delete first or create first?**

*Claude Enterprise. He made three keys, all in production.*

Create first, delete last:

1. Create a replacement for each Admin API key that he made.
2. Switch every integration over to the new keys.
3. Delete the three old keys.

Don't skip the rotation on the grounds that his account is gone. Removing him from the organization ends his own access only. The keys are owned by the organization, keys created in claude.ai don't expire, and each secret remains usable by whoever has a copy of it. Delete the old keys in the **Keys** section at https://claude.ai/admin-settings/api-access or at https://admin.claude.com/api-keys.